**Update Bundle Plugins: HTTP 400 error codes**

Update Bundle Plugins, the beta Claude API method that replaces a Claude Tag Bundle's Plugins, has six error codes with HTTP status 400, each appearing in `error.details.error_code`:

- `bundle_attachment_not_supported`
- `bundle_on_call`
- `cmek_not_ruled_out`
- `cmek_operation_unsupported`
- `plugin_limit_exceeded`
- `plugin_not_available`

`plugin_limit_exceeded` means that an update adding an entry would exceed the limit on distinct entries. `plugin_not_available` means that an added Plugin is not available to the organization.